# Design note: hosts involved in a Claude Desktop bootstrap fetch

An organization that delivers Claude Desktop configuration from a bootstrap server deals with several hosts. This note lists them with the key that governs each.

**The bootstrap server.** `bootstrapUrl` (since version 1.10628.0) holds its HTTPS address. The per-user JSON overlay it returns overrides local settings and makes those values read-only.

**The loopback host.** When `bootstrapOidc` configures browser sign-in at an OpenID Connect identity provider, the sign-in redirect returns to a loopback address. The `redirectHost` attribute allows `127.0.0.1` or `localhost` and nothing else. Reserve `localhost` for a provider whose registered redirect URI specifies it, in which case the URI for a fixed port is `http://localhost:<port>/callback`.

**The referrer of the callback.** The host of the authorization URL is accepted. To accept others, name them in `additionalRedirectReferrerHosts`, separated by spaces. The app log identifies any host that was rejected as a referrer, and that hostname is the one to add:

```json
{
  "clientId": "<client-id>",
  "issuer": "https://idp.example.com",
  "scopes": "<scope-1> <scope-2>",
  "redirectHost": "localhost",
  "additionalRedirectReferrerHosts": "login.example.com sso.example.com"
}
```

An MDM profile takes this object as one JSON string.

**A plugin marketplace on the same origin.** `bootstrapHeaders` and `bootstrapHeadersHelper` (both since version 1.32885.1) supply HTTP headers for the bootstrap fetch, statically and from an executable's output respectively. Claude Desktop sends those same headers to a plugin marketplace when two conditions hold: the marketplace shares the bootstrap server's origin, and its `allowedPluginMarketplaces` entry sets `credentialKind: "inferenceCredential"`.